Marisol maintains a build pipeline and added a rule to Claude Code meant to stop risky deletions, but she can't tell why her checking script sometimes runs and sometimes doesn't. She wants to know the order in which things get evaluated.

What she built is a Claude Code hook, a handler that runs automatically at a lifecycle point, and it resolves in five stages:

1. The event fires, such as `PreToolUse` before a tool call.
2. The `matcher` is compared with the tool name.
3. The handler's optional `if` condition is tested.
4. The handler runs and may print a decision.
5. Claude Code acts on that result, for example by blocking the call.

A miss at stage 2 or stage 3 means the hook is skipped and the tool call proceeds. When her script stays idle, those two filters are where Marisol should look.